A bug-tracker add-on sends a message to a Claude session asking for a summary of open issues. Its C# developer wants that action to show up in traces under a name her team recognizes, with the Claude API work nested below it.

She can wrap the Anthropic C# SDK call in her own OpenTelemetry span. In C#, an `ActivitySource` from `System.Diagnostics` starts such spans, and `StartActivity` takes the span's name. The SDK call goes inside the `using` block:

```csharp
var source = new ActivitySource("MyService");

using (source.StartActivity("summarize_issues"))
{
    // parameters holds a user.message event.
    await client.Beta.Sessions.Events.Send(session.ID, parameters);
}
```

The call uses the SDK's beta sessions API, with `session.ID` naming the session and `parameters` holding a `user.message` event. Her `summarize_issues` span contains the SDK span, which contains the API span. She also adds `"MyService"` to the tracer provider with `AddSource`, next to `com.anthropic.sdk.csharp*`.